**`ClaudeAgentOptions` for `ClaudeSDKClient` (Python Agent SDK)**

`ClaudeAgentOptions` is the configuration object that `ClaudeSDKClient` accepts in the Python Agent SDK. You build it with the settings you want and hand it to the client's constructor through the `options` argument. In this example, the object sets `allowed_tools` to a list containing `"Bash"` and `permission_mode` to `"acceptEdits"`.

```python
import asyncio
from claude_agent_sdk import ClaudeSDKClient, ClaudeAgentOptions


async def main():
    options = ClaudeAgentOptions(allowed_tools=["Bash"], permission_mode="acceptEdits")
    async with ClaudeSDKClient(options=options) as client:
        await client.query("Hello Claude")
        async for message in client.receive_response():
            print(message)


asyncio.run(main())
```